Traffic to a dental clinic's new booking page is lower than Rafael, the clinic's SEO consultant, expected. He needs to see which searches bring visitors, check whether Google has indexed the page and look after the site's sitemap.

Within the Google Search Console by Markifact plugin in the Claude marketplace, the component for this work is `google-search-console`. It works with Google Search Console through Markifact and has four listed uses. The first is search performance reports, which cover queries, pages, clicks, impressions, CTR (click-through rate) and position. The others are AI search results, URL indexing checks and sitemap management.

Rafael's questions map onto these uses directly. A search performance report shows the queries and clicks, a URL indexing check covers the booking page, and sitemap management covers the sitemap. The plugin's listing says that every change waits for the user's approval.